**`permissionPrompt:allowBlockedOnce` in Claude Code**

`permissionPrompt:allowBlockedOnce` chooses the `allow once` option for the command displayed in Claude Code's `Blocked by auto mode` prompt. This keybinding action defaults to Ctrl+X O and is available in v2.1.345 or later. Rebinding it in `~/.claude/keybindings.json` requires the `PermissionPrompt` context, and the first key of the new shortcut needs Ctrl or Alt.